Rafael, a financial analyst, is reading a spreadsheet file next to his chat in Claude Desktop. He asks Claude for his team's forecast dashboard, which usually opens beside the chat by itself. This time it appears as a small block among the messages, and he reports a bug to the colleague who built it.

Nothing is broken. The dashboard is an MCP App, an interface that a connector shows inside Claude, and each rendered copy of it is called a view. Its server sets `preferredDisplayMode` to `fullscreen`, which asks Claude to open the view in the side panel without a click. When the side panel already shows something else, such as a file, an artifact, or another connector's view, the view stays in the conversation. Rafael's open file is the reason. His colleague can reproduce the behavior by opening a file or artifact in the panel before asking for the dashboard.